The Claude API's beta Get a Model endpoint can be called with curl against `api.anthropic.com`. The command retrieves information about one model:

```bash
curl https://api.anthropic.com/v1/models/$MODEL_ID \
    -H 'anthropic-version: 2026-10-21' \
    -H "Authorization: Bearer $ANTHROPIC_API_KEY"
```

`$MODEL_ID` holds a model identifier or alias. The `anthropic-version` header is set to `2026-10-21`, and the API key in `$ANTHROPIC_API_KEY` is sent as a bearer token in the `Authorization` header.